# Design Note: Whose Credential Claude Tag Uses for Notion, and Where It Applies

An admin who connects Notion to Claude Tag handles one secret. This note follows that secret from the connect form to the network request.

**Ownership.** The Notion connector authenticates as Claude. No person's credential is involved, and the field name in the connect form reflects this: it is called **Claude's integration secret**. The value to enter is the internal integration secret from Notion.

**Destination.** The form's second and last field is **Allowed websites**. For Notion it arrives preset to `api.notion.com`, so the admin does not have to look up or type the host.

**Injection.** A component called the Agent Proxy adds the credential to requests. It does this at the network boundary, which lies outside the sandbox. The secret is therefore applied on the way out to Notion rather than inside the sandbox.

**Reach.** The default is broad. When a credential is the first one added for a service from the **Claude's connectors** tab, saving it turns it on in every workspace and every channel right away. An organization's first Notion credential added there follows this rule.

The practical consequence is one of ordering. Suppose an admin intends Notion for a single documentation channel as a trial. If this is the first Notion credential and the admin simply saves it, all workspaces and channels get Notion at once. Narrower reach has to be addressed before the connector is saved, while the admin is still deciding where it should apply.